**Which role grants what, and which log does each route write to? Is there one place for that?**

*I'm the project admin for Claude Models on Google Cloud (Anthropic managed) and don't want to piece it together by trial and error.*

Yes. The IAM permissions reference for Claude Models on Google Cloud (Anthropic managed) covers permissions, roles, and audit log types together: https://platform.claude.com/docs/en/api/claude-models-on-google-cloud-anthropic-managed-iam-permissions. Each API route belongs to one of two Cloud Audit Logs types. Data Access logs cover most routes and are off by default, and Admin Activity logs are always on. The reference gives log types by route, with one gap: some organization-level routes covered by Admin Activity logs aren't listed there.